`IZoomVideoSDKDelegate` is the interface behind the main event delegate in the Zoom Video SDK. The SDK communicates through callbacks, so an application implements delegate interfaces in order to receive events. In the Zoom plugin's Video SDK Linux guide, a class named `MyDelegate` derives from `IZoomVideoSDKDelegate`, overrides callbacks, and is registered on the main SDK object with `addListener`. The class below is abbreviated, since the interface has many more callbacks.

```cpp
class MyDelegate : public IZoomVideoSDKDelegate {
public:
    virtual void onSessionJoin() override { /* Session joined */ }
    // ... many more callbacks
};

// Register delegate
video_sdk_obj->addListener(new MyDelegate());
```